Before the Claude Console can show Terraform commands with your own values, Anthropic has to know which Google Cloud Storage bucket you intend to use for customer-owned storage in Enterprise Frontier Safeguards, a beta feature. You supply that information by registering the bucket with the Admin API. No Google Cloud resource is made at this point, because the Terraform apply builds the real bucket later. What you get is a record on Anthropic's side, named an External Storage in the API and a storage destination in the Console.